Sellers on a used-bicycle marketplace wait several seconds while Claude checks comparable prices and writes a listing. The developer has been stuffing "be quick, don't overthink" into the prompt and wants a proper control.

That control is the effort parameter. It governs how much thinking, tool calling, and self-verification a Claude model does. Lower effort usually costs less per task and is often faster.

Two details matter before he changes it. The default on the Messages API differs by model: Claude Opus 5.5 defaults to `medium`, while Claude Sonnet 5.5 defaults to `high`, so he should confirm where his model starts. The accuracy lost at a lower level also depends on both the task and the model. He therefore tries lower levels on a sample of real listings and checks the output quality.